**Q: With fal Agent, do I have to pick the generative model myself?**

You can leave that choice to the agent. fal's Claude Marketplace listing includes a capability titled "Create with natural language," which it explains as: "Describe your creative goals and let fal Agent select models, coordinate generation, and iterate on results." Your part is stating in ordinary words what you want to make. fal Agent, a creative agent powered by Claude, then handles three jobs: choosing the models, coordinating the generation, and iterating on what comes back. It has access to generative media models through fal's API.